An editor plugin that fixes failing mobile-app tests runs dozens of tool calls per task. Deep into a run, its logs show 60% of input reused at the cheap rate and 15% billed as plain input. The author wonders whether that is normal.

It is well below what production coding agents showed. The cheap rate is a read from the Claude API's prompt cache, which stores a repeated prompt prefix. In Anthropic's aggregated first-party usage for the 14 days ending August 23, 2026, about 72% of coding organization-days (one organization's agent-loop traffic on one day, with caching in use) read 80% or more of their input tokens from the cache. In a six-hour sample, coding requests with 25 or more prior tool calls split 92% read, 7% write and under 1% uncached.

Compute the same three-way split from each response's `usage` fields and inspect the requests that fall short.